**Four shortcuts to avoid when a Claude Enterprise MCP tunnel adopts the CA that setup added**

An MCP tunnel install that lost its stored certificate authority (CA) moves to the one that setup added under **Certificates**. The work needs OpenSSL 3, and on a research preview tunnel it applies from release 3.0.0.

**Restarting Helm pods by hand before verifying.** The restart belongs behind the check. With the CA already exported from the `mcp-tunnel` Secret to `ca.crt`, run the commands as one chain, so that a failed verification prevents the rollout:

```bash
kubectl -n mcp-tunnel get secret mcp-tunnel -o jsonpath='{.data.tls\.crt}' | base64 -d |
  openssl verify -no-CApath -no-CAstore -CAfile ca.crt &&
  kubectl -n mcp-tunnel rollout restart deployment/mcp-tunnel &&
  kubectl -n mcp-tunnel rollout status deployment/mcp-tunnel
```

**Waiting indefinitely on Docker Compose.** The proxy, `mcp-proxy`, should log `TLS certificate reloaded` with a time after setup ran. Give `docker compose logs --since 1h mcp-proxy` 2 minutes of repeated runs. If the line is still absent, create the proxy and tunnel client containers again.

**Assuming that the install holds the added CA.** A passing `openssl verify` shows that the stored CA signed the stored server certificate. Whether that CA is the one that setup added is a separate check: print the install's CA fingerprint and ask an Owner or Primary Owner to compare the two. When they differ, the next task is to replace the CA that setup created.

**Tidying up Certificates after a failed check.** Two results call for leaving every CA in place: a verification that doesn't print `OK`, and a fingerprint mismatch. A revoked CA causes immediate request failures on any install that still uses it, and they last until an Owner adds the CA again or you replace it.